# Worked example: tracing a Bash script back to its Claude Code session

A developer has a Bash script that people run by hand and that Claude Code also runs as a hook command. She wants each run to record where it came from.

```bash
if [ "$CLAUDE_CODE_CHILD_SESSION" = "1" ]; then
  echo "started by Claude Code" >> /tmp/runs.log
fi
if [ -n "$CLAUDE_CODE_BRIDGE_SESSION_ID" ]; then
  echo "session: $CLAUDE_CODE_BRIDGE_SESSION_ID" >> /tmp/runs.log
fi
```

The first test relies on `CLAUDE_CODE_CHILD_SESSION`. From v2.1.172, Claude Code sets it to `1` in hook commands, status line commands, and subprocesses of the Bash, PowerShell, and Monitor tools. Stdio MCP server subprocesses do not get it.

The second test reads `CLAUDE_CODE_BRIDGE_SESSION_ID`, available from v2.1.199. Claude Code supplies it to Bash tool and hook command subprocesses only while a Remote Control connection is active and removes it once that connection ends, which is why the script checks for an empty value. The value is the session ID in `session_` form, matching the identifier in the session's `claude.ai/code` URL. A script in a cloud session reads `CLAUDE_CODE_REMOTE_SESSION_ID` instead.

To see what Claude Code itself is doing, she then collects a debug log:

```bash
export CLAUDE_CODE_DEBUG_LOGS_DIR="/tmp/claude-debug.txt"
export CLAUDE_CODE_DEBUG_LOG_LEVEL="verbose"
claude --debug
```

`CLAUDE_CODE_DEBUG_LOGS_DIR` replaces the default log file path, `~/.claude/debug/<session-id>.txt`, but does not switch debugging on. That takes `--debug`, `/debug`, or the `DEBUG` environment variable, while the `--debug-file` flag handles both jobs together. `CLAUDE_CODE_DEBUG_LOG_LEVEL` sets the minimum level written to the file: `verbose`, `debug` (the default), `info`, `warn`, or `error`. Her choice of `verbose` adds high-volume diagnostics such as full status line command output; `error` would cut the noise.